**Q: Newbie here. In Claude Managed Agents my main agent writes the prompts for a dynamic workflow's agents. How can I check that "prices are in euros" was passed on to all of them?**

Ask for exact wording, then look for it. In the system prompt, attach this instruction to the rule:

```text
All prices are in euros. State this to every agent word for word.
```

After a run, search the workflow for the rule's words. Word-for-word copying is what makes a plain text search meaningful.

Managed Agents (beta) returns the workflow on no stream or endpoint, so ask the agent to print it. That is a paid turn and yields the agent's own copy, not a record. Apply the prompt change with `agents.update()`, and test in a new session, because existing sessions keep their starting version.